**Q: Two Claude Code plugins might each ship a skill called review. Won't the names collide?**

Skills that come from a plugin are namespaced so that multiple plugins can coexist. A plugin is Claude Code's installable bundle of skills, hooks, subagents, and MCP servers, and a skill is a markdown file of knowledge, workflows, or instructions that you can invoke with a command. For a plugin skill, the command carries the plugin's name as a prefix. A `review` skill from a plugin called `my-plugin` looks like this:

```
/my-plugin:review
```

Another plugin's `review` skill would sit under that plugin's own namespace.